**The `/recap` command in Claude Code**

`/recap` generates a summary for display in your terminal. Claude Code appends that summary as command output and leaves your message history in place, so the cached prefix, the already processed start of the request, stays intact. This sets it apart from `/compact`, which replaces the message history with a summary and invalidates the conversation layer of the prompt cache.